**Q: I've negotiated trading agreements for years. What would Claude do with one, and would we have to build that review ourselves?**

Anthropic's guide "The AI investment firm" describes three steps for legal review at investment firms. Claude checks trading and deal agreements against the firm's playbook, flags the places where an agreement deviates from it, and drafts redlines, meaning marked-up changes to the text. As for building it, Anthropic's open-source legal plugin for Claude and Claude Code includes a ready-made command for this review. The guide says the outcome for counsel is that they can spend more of their time on negotiation.